**Incident review: the itinerary change that the agent didn't see**

*System:* a travel assistant on Claude Managed Agents (beta, header `managed-agents-2026-04-01`) with async tools, where the agent starts scripts that make its tool calls.

*What happened.* The primary thread was idle with `requires_action`, because a script's custom tool call was waiting for our service to return a seat choice. The traveler typed a new date, and we sent it as a `user.message`. Moments later the thread was idle again with `requires_action`, the seat call was still waiting, and the agent hadn't reacted to the date. We reported the change as accepted.

*Cause.* The event stream held a `session.error` whose `retry_status` had the type `exhausted`, and the error came from outside a model request. That kind of stop can arrive while the server starts to run any thread again, which includes the moment just after an answer or a message, and it sends the thread back to idle. Because a call still waited on us, the platform repeated `requires_action` and kept the scripts open. In this situation, whatever we sent, message or answer, remains unread until the thread receives another input.

*Wrong assumptions.* We treated a sent message as a read message, and we treated a repeated `requires_action` as routine without looking for an error before it.

*Changes.*
- After each send, the service checks for an `exhausted` error before it tells the traveler that the agent has the change.
- When this error comes at a restart, the service uses the idle event to learn what becomes of the scripts. `requires_action` means that they survive. `retries_exhausted` means that the server will end every one of them the next time the thread runs.
- A message caught this way stays marked as pending until further input goes to the thread, such as the seat answer.